**The four scoring dimensions of lead-triage, compared**

The lead-triage skill, part of Anthropic's small-business plugin, gives every HubSpot lead a composite score from four dimensions that draw on different data.

| Dimension | What it looks at | Condition |
|---|---|---|
| Engagement | Email replies, opens, site visits in HubSpot | Last 30 days only |
| Company fit | Industry and employee count | Read from the associated company, not the contact record |
| Urgency | Lead age, stage duration, note keywords | Note bodies must be fetched |
| Recency penalty | Time of last activity | Subtracts points if under 24 hours ago |

Company fit measures the lead against the owner's ideal customer profile (ICP), whose default is any industry and 1–50 employees. Leads with no associated company can have industry and size filled in from their email domain, provided a lead-data connector (Apollo or Clay) is connected. This enrichment is metered. Claude is told to state the number of rows and the cost in credits, to proceed only on the owner's yes for that run, and to write nothing enriched back to the CRM.

Urgency searches notes for "urgent / ASAP / deadline / budget approved". A count of notes cannot trigger that check, so the note bodies have to be retrieved through HubSpot's contact → notes association.

After scoring, the skill tests whether the results separated. A gap of less than 10 points between the highest and lowest composite means the CRM offers no signal to rank on. Claude then follows the flat-score path: it does not call the order a ranking, says plainly that the signals are empty, and orders by CRM facts. The skill's stated reason is that "A false ranking sends the owner to call the wrong person."